**How to read and update an issue with the claude-cookbooks review-issue command**

The command in `.claude/commands/review-issue.md`, part of `anthropics/claude-cookbooks`, works through `gh`, the GitHub CLI. In each call below, `$ARGUMENTS` stands for the issue number.

**1. Know the permitted tools.** The `allowed-tools` line in the file's frontmatter lists `Bash(gh issue view:*)`, `Bash(gh issue list:*)`, `Bash(gh issue comment:*)`, `Bash(gh issue edit:*)` and `Bash(gh issue close:*)`, together with Read, Glob, Grep and AskUserQuestion.

**2. Fetch the issue.** One call returns the details as JSON, comments included:

```bash
gh issue view $ARGUMENTS --repo anthropics/claude-cookbooks --json number,title,body,author,labels,state,comments,createdAt
```

**3. Review Claude's findings.** Before anything changes on GitHub, Claude presents an Issue Summary, a Classification, a Validity Check, a Suggested Response, Suggested Labels and a Suggested Action.

**4. Approve or decline.** Through AskUserQuestion, Claude asks whether to post the response, add the labels and, if appropriate, close the issue. It acts only on what you approve.

**5. Let the approved actions run.** Posting a comment:

```bash
gh issue comment $ARGUMENTS --repo anthropics/claude-cookbooks --body "YOUR_RESPONSE"
```

Adding labels:

```bash
gh issue edit $ARGUMENTS --repo anthropics/claude-cookbooks --add-label "label1,label2"
```

Closing has two forms, one giving a reason and one leaving a comment:

```bash
gh issue close $ARGUMENTS --repo anthropics/claude-cookbooks --reason "not planned"
gh issue close $ARGUMENTS --repo anthropics/claude-cookbooks --comment "Closing because..."
```

All of these calls carry `--repo anthropics/claude-cookbooks`.